**Shouldn't the logo in the Claude button have an accessible label? I was taught to label every image.**

Not this one. The button's words, such as "Sign in with Claude" or "Link your Claude organization", already name it, so the logo should be hidden from screen readers. Anthropic's sample HTML for the Claude Platform OAuth buttons does this with `aria-hidden="true"` on the SVG:

```html
<svg xmlns="http://www.w3.org/2000/svg" viewBox="0 0 24 24" width="20" height="20" aria-hidden="true">
  <!-- logo path -->
</svg>
```

Do the same in a button built without HTML, such as in a mobile or desktop app: hide the `claude-logo.svg` logo from screen readers there too. Claude Platform OAuth is a Beta Service, so it can change and might not be suitable for production use.